**Does the model still see its tool calls after a new question?**

Yes. After a tool loop and a fresh text message, the Claude API still processes the earlier `tool_use` block, the `tool_result` that answered it, the assistant's text and every user message, with cache breakpoints in their places. Only the reasoning, carried in thinking blocks, drops out. That pattern identifies a model that strips earlier thinking by default: Claude Haiku 4.5 or, on a platform that still serves it, Claude Sonnet 4.5, Claude Opus 4.1, Claude Opus 4 or Claude Sonnet 4. Any user message other than a tool result sets it off.